**Where's a sample app for custom Zoom layouts?**

Zoom's sample app for custom layouts is at https://github.com/zoom/zoomapps-customlayout-js. The Immersive Experiences guide in the Zoom plugin, a partner-built Claude plugin in Anthropic's knowledge-work-plugins repository, points to it for developers using the Zoom Layers API to replace the standard gallery view with their own video layout. The guide lists the sample app next to three detailed guides: a Layers Immersive Example with complete podcast layout code, a Layers API Reference covering all drawing methods, and a Camera Mode Example on virtual camera overlays.